With workload identity federation, a federation rule can cover several workspaces. The token exchange then needs to be told which workspace it should target. In Claude Code you supply that answer by putting the workspace's ID in an environment variable, `ANTHROPIC_WORKSPACE_ID`, which is meant for rules whose scope spans more than one workspace.